**Q: We're about to share a project channel with a vendor through Slack Connect. It has had a Claude Tag bundle on it for months. I assume sharing resets that and the vendor's people get nothing?**

That assumption is wrong. Once Claude is turned on in the Slack Connect channel, bundles attached directly to the channel apply there, and that includes any you attached before the channel was shared with the other company. Claude can also use those bundles' connectors for the vendor's people in the channel, not only for your own colleagues.

To see what is attached, open the channel's page on the **Channels** tab of the Claude Tag admin settings and review the bundles under **Claude's access** before Claude is turned on in the shared channel.